**Q: My copy of Anthropic's `ant` CLI is months old and a feature I need requires a newer version. How do I update it? And could I choose an exact release?**

Run the install script a second time. It serves as the upgrade path for `ant` on Linux, WSL and macOS, and it brings in the latest release without sudo:

```sh
curl -fsSL https://platform.claude.com/install/ant.sh | sh
```

For an exact release, change the end of the pipe from `sh` to `sh -s X.Y.Z`, replacing `X.Y.Z` with the version number you want:

```sh
curl -fsSL https://platform.claude.com/install/ant.sh | sh -s X.Y.Z
```

The first form tracks the newest version, and the second installs the one you name.